# Four identical span names for two requests

A tool loop that sends two Messages API requests produces four OpenTelemetry spans with the same name once SDK tracing and API tracing are both set up. The repetition is expected. Every request gets an outer CLIENT span from the Anthropic SDK and an inner SERVER span from the Claude API, and both are called `anthropic.messages.create`. Here the sender is the Messages tool runner, the SDK helper that executes your tools and hands the results to Claude in a follow-up request.